Each alert about the recruiting firm's interview-scheduling agents arrives on time, but it gives the reader nothing to click. The team's workaround is a browser bookmark and a note pinned in chat with the console's address.

The firm's self-hosted Managed Agents server can put that link into its risk detection emails, which are the messages about flagged sessions. The link depends on the `console.url` setting. When the emails have no link to the console, set `console.url` and apply the change.

The value has to be an `https` address made of only the scheme, host, and port. Otherwise the server log shows `console.url is not an https URL` or `console.url carries a path`, and the address needs correcting, followed by a restart of the server.